A managing attorney has to choose which workflow to move into a Claude Project first. NDA review has a thorough playbook and current templates. Vendor agreement review mostly depends on what one long-serving colleague remembers.

The best-documented process is the place to start, which here means NDAs. Claude builds the review standards guide, the reference document the Project relies on, from the materials it is given. A thorough playbook and up-to-date templates therefore produce a stronger guide.

For vendor agreements, where the standards are informal tribal knowledge, she should consider treating this as an opportunity to formalize the approach first. Once the colleague's rules are written down, Claude can systematize them into a guide and project instructions for a Project of their own.